Before approving a new data source for his team, a procurement manager at a utility asks a basic question: who produces this energy research, and who else relies on it?

The source in question is the Energy Aspects plugin in the Claude marketplace, and its listing answers him in one sentence: "Energy Aspects is an independent research firm trusted by traders, investors, and energy professionals worldwide." This tells him that the listing presents Energy Aspects as a research firm and as independent, and that it names three groups of users. His colleagues at the utility belong to the third group, energy professionals. In his approval note he attributes the statement to the marketplace listing, since it is the listing's own description of the firm. He also records what the plugin offers AI agents: research reports, real-time analyst commentary, and timeseries data across oil, gas, power, and related markets.